`nextCursor` is an optional string in `ListToolsResult`, the result that a Model Context Protocol (MCP) server returns for `tools/list` in the 2026-07-28 schema. It is an opaque token that represents the pagination position after the last result returned. When the field is present, as in `"nextCursor": "next-page-cursor"`, there may be more results available beyond the tools in the current response.